**`sandbox.allowNestedUserNamespaces` in Claude Code**

`sandbox.allowNestedUserNamespaces` is a Claude Code setting that lets sandboxed commands on Linux create user namespaces, as Chromium and rootless podman do. It was added in Claude Code 2.1.305 on October 20, 2026. The setting carries a warning: commands allowed to create user namespaces can use them to get around the sandbox's file protections.